Microsoft 365 is the included server for three connector categories in the Enterprise Search plugin of anthropics/knowledge-work-plugins. The first is email (`~~email`), for which no other options are listed. The second is cloud storage (`~~cloud storage`), where Dropbox appears as another option. The third is office suite (`~~office suite`), whose other option is Google Workspace. Each `~~` name is the placeholder for the tool connected in that category.